A single `search_result` block in the Claude Messages API keeps one `source` and one `title` while its `content` array holds as many text objects as the document needs. With `"citations": {"enabled": true}` set (citations are disabled by default), each text object becomes a passage that can be cited separately from the others.

```json
{
  "type": "search_result",
  "source": "https://docs.company.com/quickstart",
  "title": "Getting Started Guide",
  "content": [
    { "type": "text", "text": "Step 1: Sign up for an account." },
    { "type": "text", "text": "Step 2: Generate an API key from the dashboard." },
    { "type": "text", "text": "Step 3: Install the SDK and initialize the client." }
  ],
  "citations": { "enabled": true }
}
```